Search, fetch and sandbox tools consume part of an agent's wall-clock time, so minutes measured in Anthropic's harness would not carry over to another Claude API deployment. The measured runs also sent tool use through an internal safety check that customers' requests skip; it lengthened every request and likely inflates the DRACO research savings a little, since agents without time prompts made more requests. Because tool speeds differ, the Claude Opus 5.5 savings from the time-matters sentence and elapsed-time clock are stated as ratios: each task's ratio between two configurations is computed, and the median is the typical-task figure.